`instanceof` is the test to use on an error thrown by the Claude API TypeScript SDK (`@anthropic-ai/sdk`). The SDK provides typed exception classes, reachable as properties of the imported `Anthropic` object, and a `catch` block compares the caught value against them. Code should never decide what went wrong by matching strings in the error message.

```typescript
import Anthropic from "@anthropic-ai/sdk";

const client = new Anthropic();

try {
  await client.messages.create({
    model: "claude-opus-5-6",
    max_tokens: 16000,
    messages: [{ role: "user", content: "Name three prime numbers." }],
  });
} catch (error) {
  if (error instanceof Anthropic.AuthenticationError) {
    console.error("Invalid API key");
  }
}
```